**Reading how an agent's web fetches are permitted, in Terraform**

To see the permission policy that governs execution of an agent's `web_fetch` tool, a Terraform configuration can read the agents that the Anthropic Terraform provider returns in the `items` list of its `anthropic_beta_agents` data source. The policy has three read-only attributes, none with nested fields in the schema:

```
always_allow
always_ask
auto
```

They sit under `items.tools.agent_toolset_20260401.configs.web_fetch.permission_policy`. The provider's source address is `anthropics/anthropic`.